**Most of my MCP server's tools are public, but a couple need the user to log in. Which auth option do I pick when submitting to Claude's directory?**

Choose **Required when the server asks**. It's meant for a server that starts without sign-in and where only some tools need it.

You'll find it in the Authentication step of the Connectors Directory developer portal at claude.ai/directory/manage. The **How users authenticate** section there has two settings. **Authentication requirement** is where you say whether users must sign in, which is the question your mixed setup raises. **Authentication methods** is where you say how they sign in. The directory requires OAuth 2.0 for authenticated services.